**`--strict-mcp-config` in the Claude Code CLI**

`--strict-mcp-config` makes Claude Code skip the MCP (Model Context Protocol) servers configured in places such as `.mcp.json`, `~/.claude.json`, or a plugin. It loads the servers you pass through `--mcp-config` instead.

```bash
claude --strict-mcp-config --mcp-config ./mcp.json
```

One server can still appear. Claude Code may load its built-in `claude-artifacts` server, which Claude uses to publish artifacts, unless artifacts are turned off for the session.